**Component directories in the email agent demo**

`agent/custom_scripts/components/` is the folder for custom component files in the UI state and components system specified for the email agent in the anthropics/claude-agent-sdk-demos repository. A component is a React component that renders persistent UI state in the chat interface, and each one is a TypeScript `.tsx` file. A second folder, `client/components/custom/`, holds dynamically loaded components.

```
agent/custom_scripts/
└── components/
    ├── spending-chart.tsx
    ├── package-timeline.tsx
    ├── task-kanban.tsx
    └── [custom-component].tsx

client/components/custom/
└── (dynamically loaded components)
```